**Q: First step for rolling out the Intune version of Claude?**

Contact Anthropic. For Claude for Intune, the managed Claude app for iPhone and iPad announced on October 5, 2026, an organization begins by asking its account team or Claude support to enable Microsoft sign-in for its email domains. Either contact works for the request. The IT team then finishes setup, and after that employees download the app and sign in with Microsoft and the company's single sign-on (SSO). The organization must be on an Enterprise plan with SSO set up for Claude.